**Q: My Managed Agents agent has no effort configured. Safe to assume it behaves like my direct API calls to the same Claude model?**

That assumption can be wrong. Effort controls how many tokens Claude spends on a response, and when Managed Agents receives no value it applies a default level. For some models, that default is different from the one the Messages API uses, so the same model left unconfigured may run at different levels in the two products. To know which level you are getting, set it yourself. Managed Agents accepts `effort` in two places: on the agent's model object, or in a session's model override. The Messages API uses a different location, `output_config.effort` on the request.